Claude's search results feature is eligible for HIPAA readiness. It works through `search_result` content blocks, each carrying your text, a source and a title that Claude can cite in retrieval-augmented generation (RAG) applications. The HIPAA status is listed simply as eligible, and the applicable endpoint is `/v1/messages` with a `search_results` source.